**Replacing provider search versus removing search**

An administrator of Claude Desktop on third-party (3P) who wants to move away from provider-side search has two separate choices. To keep search but change who runs it, configure the built-in web search, the bundled `websearch` server. The model's search calls then go to that server, and provider-side search is no longer offered. To leave users with no web search at all, put `"WebSearch"` in `disabledBuiltinTools`. Doing both is a mistake, because that entry blocks the built-in tool too.